Priya, a privacy program manager at a subscription business, keeps hearing reasons why a new feature should skip review. The use-case-triage skill in the privacy-legal plugin of Anthropic's claude-for-legal GitHub repository anticipates them. It sorts a processing activity into PROCEED, PIA REQUIRED, DPIA MANDATORY or STOP (a PIA is a Privacy Impact Assessment, a DPIA the GDPR's mandatory assessment), and it lists five edge cases that neither bypass triage nor automatically earn PROCEED: "it's anonymized", "we already do something similar", "just a pilot", "the vendor handles all the privacy", and inferred data or derived attributes. She can describe the feature to the skill:

```
/privacy-legal:use-case-triage "New feature that uses behavioral data to personalize content recommendations"
```

If one of those five arguments comes up, the skill has Claude examine it rather than accept it. The result is a draft for attorney review, not a legal conclusion.